**Our review bot on Claude Managed Agents has no business running shell commands. If I take `bash` away, do I lose the whole built-in toolset along with it?**

No, `bash` can be removed by itself. The built-in tools arrive through one `agent_toolset_20260401` entry in the `tools` array of the `POST /v1/agents` body. Keep that entry, set `"enabled": true` in its `default_config` so the toolset is on by default, and list `bash` as the exception in `configs`:

```json
{
  "type": "agent_toolset_20260401",
  "default_config": { "enabled": true },
  "configs": [{ "name": "bash", "enabled": false }]
}
```

This entry leaves `web_fetch` and `web_search` on too. Unless the bot's job needs the web, add a `configs` object with `"enabled": false` for each. Managed Agents is in beta, so the request carries `anthropic-beta: managed-agents-2026-04-01`.